CB Insights has a listing in the Claude plugin marketplace, at claude.com/marketplace/plugins/cb-insights. The listing carries the tagline "Predictive intelligence on private companies" and offers an "Add to Claude" link, so a user can add the CB Insights plugin to Claude from that page. The tagline states the plugin's subject, which is private companies and predictive intelligence about them.